**Can't find the key setting in the Claude Console**

*Q: Clicked around for ten minutes. Where's the option to pick our own encryption key for a workspace?*

It's on the Data retention page of the Claude Console, at `platform.claude.com/data-controls/retention`. Select the workspace at the top of the page, choose your customer-managed key (the key you created in your own key management service and registered with Anthropic) under **Encryption key**, and save. You need to be an Organization Admin, and the attachment is permanent.

For a workspace on Anthropic-managed storage, saving completes the setup. If the workspace will use customer-owned storage, connect a storage destination to your organization under **Storage destinations** before you attach the key.